A sales coordinator named Leo tries to approve a new Zoom app for his team and cannot, while his company's administrator approves the same app without trouble. The app's developer needs to explain why.

The answer lies in scope levels. Scopes are the permissions a Zoom app requests, and according to the zoom-oauth skill in the partner-built Zoom plugin (anthropics/knowledge-work-plugins), a scope's level decides who can authorize it:

- A scope with no suffix is user-level, and any user can authorize it.
- A scope ending in `:admin` requires an admin role.
- A scope ending in `:master` requires the account owner (multi-account).

If the app asks for an `:admin` scope, Leo cannot grant it without the admin role. The developer can check the suffixes on the requested scopes and read `concepts/scopes-architecture.md` in the skill for details.